**Q: We saw `invalid_grant` and `invalid_scope` come back as expected during the operator's test run. Does that sign off the whole integration?**

It signs off two checks. For workload authorization grants from a self-hosted Claude Managed Agents deployment, the operator's tests try only your authorization server's `agent_id` check, expecting `invalid_grant`, and its `scope` check, expecting `invalid_scope`. Confirm the untested checks in your configuration, and verify that a self-signed grant or client assertion fails on its signature.

The MCP server needs two tests of its own. Send it a working token with two letters near its end swapped, then a valid token issued for another audience. Each must get `401`.